**Compliance API says session tags "can't be read right now". How long do I wait?**

At least the number of seconds in the response's `retry-after` header. The local session endpoints, which serve sessions run on users' machines, return this 503 `overloaded_error` when the API is unable to read a session's tags:

```text
The tags of one or more sessions can't be read right now. Try again after the number of seconds in the `Retry-After` header.
```

Retry with exponential backoff and treat the header value as the minimum delay. Your `page` cursor, the pagination value on the failed request, should stay unchanged. If the error comes back across separate runs, send the `request-id` response header to your Anthropic representative.